**`listSessions()` in the TypeScript Agent SDK**

`listSessions()` is a function exported by `@anthropic-ai/claude-agent-sdk`, the TypeScript Agent SDK. It discovers past sessions and lists them with light metadata. The call can be filtered to one project directory, or it can cover every project. Its single argument, an options object, is optional, and the promise resolves to an array of `SDKSessionInfo` records, one describing each session.

```typescript
function listSessions(options?: ListSessionsOptions): Promise<SDKSessionInfo[]>;
```